**Troubleshooting: a Claude Fable 5.1 agent reads files one call at a time**

*Symptom.* After moving a coding agent on the Claude API to Claude Fable 5.1 (`claude-fable-5-1`), responses contain fewer parallel tool calls, meaning fewer turns where several tools are requested together.

*Cause.* Claude Fable 5.1 may issue fewer parallel calls than earlier models. The difference shows most in long agent loops where the next reads are only implied, as in custom coding agents, bash and text editor harnesses, and computer use. Standard function calling is unaffected.

*Fix.* Add an instruction telling the model to batch independent tool calls.

*Related prompts.* General system prompts also encourage parallelism. The short form for Claude 4 and later models is one sentence: "For maximum efficiency, whenever you need to perform multiple independent operations, invoke all relevant tools simultaneously rather than sequentially." The stronger form, recommended when the default isn't sufficient, includes examples about file reads and read-only commands:

```text
<use_parallel_tool_calls>
For maximum efficiency, whenever you perform multiple independent operations, invoke all relevant tools simultaneously rather than sequentially. Prioritize calling tools in parallel whenever possible. For example, when reading 3 files, run 3 tool calls in parallel to read all 3 files into context at the same time. When running multiple read-only commands like `ls` or `list_dir`, always run all of the commands in parallel. Err on the side of maximizing parallel tool calls rather than running too many tools sequentially.
</use_parallel_tool_calls>
```

*Also check.* Confirm that the request's `tool_choice` object doesn't set `disable_parallel_tool_use: true`. With the type `auto`, that flag caps each response at one tool call.